**Q: We deploy Claude on more than one platform. `thinking.block_binding` is accepted on one and rejected on another. How do we handle both?**

`thinking.block_binding` is a beta field that needs the `thinking-binding-controls-2026-08-01` beta header. Without the header, the response is a 400, `block_binding: Extra inputs are not permitted`. Where the controls beta is offered, send it:

```
anthropic-beta: thinking-binding-controls-2026-08-01
```

Where the beta is not offered, remove `block_binding` from the request and use strip-and-retry for `Invalid signature in thinking block` errors. That means deleting the thinking block the error names and every later one, keeping text and tool calls, and resending. Delete every thinking block if the history contains `role: "system"` messages or two same-role messages in a row.